`Anthropic.Vertex`, `Anthropic.Bedrock`, `Anthropic.Aws`, `Anthropic.Foundry` and `Anthropic.GoogleCloud` are the platform packages of the Anthropic C# SDK. `Anthropic.Vertex` serves Claude Models on Google Cloud (Google managed), and `Anthropic.GoogleCloud` serves Claude Models on Google Cloud (Anthropic managed), with a client that is in beta. `Anthropic.Bedrock` covers Amazon Bedrock, while `Anthropic.Aws` covers Claude Platform on AWS and is available in beta. `Anthropic.Foundry` is the package for Microsoft Foundry.